To get a local PDF into the Claude Files API and obtain an ID for it, a Java program builds upload parameters around the file's path and submits them. The ID comes back inside a `FileMetadata` object, readable as `meta.id()`. In the Anthropic Java SDK, version 2.56.0 or later and with no beta header, the method that does this work is `upload` on `client.files()`.

```java
FileMetadata meta = client.files().upload(
    FileUploadParams.builder()
        .file(Paths.get("/path/to/doc.pdf"))
        .build());
System.out.println(meta.id());
```